The `query` string in the April 2024 Claude Cookbook recipe "Extracting structured JSON using Claude and tool use" is the user prompt sent to Claude. It has two parts. First, the input text is wrapped in XML-style tags such as `<article>` or `<document>`. Second, a closing instruction names the tool explicitly. In the Python summarization example, `article` holds the page text and `print_summary` is the extraction tool:

```python
query = f"""
<article>
{article}
</article>
Use the `print_summary` tool.
"""
```